**Q: My understanding is that if I ask the TRES recon gaps skill for "just BTC", it still pulls the gaps first and narrows them down afterwards. Have I got that right?**

Yes. In the tres-recon-gaps skill, part of the TRES Finance plugin for Claude Code, the asset filter is applied after the fetch. Claude is told to note the assets you named, retrieve the reconciliation gaps, and then keep only the rows whose `asset.symbol` matches a symbol you asked for before displaying anything. Matching is case-insensitive, so "btc" and "BTC" select the same rows.

The filter is optional. Naming several assets, as in "for ETH and USDC", keeps rows for each of them. If you name no assets at all, the skill has Claude fetch and display every gap.